**Thinking variants, effort and fast mode in the Anthropic managed offering**

Adaptive thinking, extended thinking, interleaved thinking and preserved thinking are available on Claude Models on Google Cloud (Anthropic managed), and so is turning thinking off. This offering is the Claude API that Anthropic runs for customers who connect through a Google Cloud project. Two thinking features, progress updates and thinking titles, are in beta. Effort and fast mode are supported without a beta label, while per-message effort and task budgets are beta. Because model support is documented per feature, confirm it under **Availability** on the relevant page before relying on a variant.